# Call script: briefing a customer's Google Cloud engineer on their EFS bucket

Use this outline when your organization is connecting a customer's Google Cloud Storage bucket for Enterprise Frontier Safeguards (EFS) in the Claude Console on Claude Platform. It assumes that you selected the customer's user profile while connecting, which can't be done later, and that you talked to your Anthropic account team first, as the beta calls for.

**Hand over the materials.** Give the engineer what the **Create in Google Cloud** step shows. The full package is the Cloud Storage setup steps, the Terraform file, and two `terraform` commands from the Console. For an Amazon S3 customer, the matching step is **Create in AWS**.

**Set the scope.** "Do only the Google Cloud steps, and use the file and commands we gave you, because the commands carry your user profile ID. The other steps are ours. If something fails, bring it to us."

**Correct the paths.** "General EFS guidance puts folders under `<organization ID>/`. Yours are one level deeper, under `<organization ID>/<user profile ID>/`. Use that prefix for the access you grant reviewers, for `safeguards-data/slab/`, and for `review-responses/`. Anthropic reads your responses to Safety Cases from `review-responses/`."

**Ask for a signal.** "Tell us when you have run the setup."

**After the call.** Suppose the engineer confirms at 14:05. The grants need 10 minutes to take effect, so click **Test setup** at 14:15 or later. If you closed the dialog box in the meantime, click **Finish setup** beside the bucket before testing. The bucket becomes selectable for a workspace only once the test passes.